Over SSH, an engineer is trying out a log-explaining helper on a headless Linux box that she uses for development. She needs to sign in to call the Claude API, but the box has no web browser, and the standard sign-in of the `ant` CLI opens a browser-based OAuth flow against the Claude Console.

The `--no-browser` flag covers remote hosts and any other environment without a local browser:

```bash
ant auth login --no-browser
```

With this flag, `ant` prints the authorize URL. She visits that URL from a device that has a browser, completes the sign-in, and pastes the returned code back into the terminal.

This is still an interactive sign-in with a person at the keyboard. Non-interactive workloads such as CI, servers and containers should use Workload Identity Federation instead.